The owner of a coworking space asks for a comparison of desk prices at rival spaces. Her developer knows an agent can have its work graded, but faces a blank page when writing the grading criteria.

In Claude Managed Agents, an outcome (a `user.define_outcome` event) is graded against a rubric, and a starter rubric is simply a Markdown string whose criteria are meant to be tuned. This TypeScript starter for competitor pricing fixes the output file, requires a source URL for every claim, asks for a table row per competitor, demands current prices that name their origin, and bans leftovers:

```typescript
const STARTER_RUBRIC = `# Report rubric - starter, tune the criteria
- Output is a single \`report.md\` in /mnt/session/outputs/
- Every claim cites a source URL
- Includes a summary table with one row per competitor
- Prices are current as of the run date and each row says where it was read from
- No placeholder text, TODOs, or empty sections remain
`;
```

The string is passed as `rubric: { type: "text", content: STARTER_RUBRIC }`.